# Running `ant apply` Without a Terminal

`ant apply` is the command in the `ant` CLI (version 1.30.0 or later) that creates and updates Claude API resources, such as agents, skills and deployments, from files in a repository. At an interactive terminal it prints a plan and waits for approval. A CI runner has no terminal, so nobody can answer the prompt. In that case the command prints the plan and stops with this message:

```text
cannot ask for confirmation without a terminal; re-run with --yes to apply, or --dry-run to see the plan only
```

The two flags in the message correspond to two stages of a pipeline.

**Before merge.** On a pull request, run `ant apply --dry-run .` so that reviewers can read the plan. Nothing is applied, and the lockfile, `claude-lock.json`, which records the ID of each resource the files created, is not written. The output is informational only: the exit code is 0 even when the plan is blocked.

**After merge.** On the default branch, run `ant apply --yes .`. The `--yes` flag skips confirmation, and applying without a terminal requires it. The trailing `.` names the project directory. Without it, `ant apply --yes` reconciles only the files that the lockfile already tracks, and a newly added file is skipped.

A separate flag controls how much the plan shows. `--verbose`, or `-v`, adds the unchanged resources and prints field values in full.

```bash
ant apply --dry-run --verbose .   # pull request: detailed plan, no changes
ant apply --yes .                 # default branch: apply everything in the project
```